Three or four executive bios of 300-400 words apiece, an analysis of 5-10 competitors and an assessment of 8-12 risks must all be finished within the 6,000-8,000 word company research before the equity report is assembled. These checks on the Task 1 document form part of the pre-assembly checklist for Task 5 of the initiating-coverage skill, found in Anthropic's financial-services repository on GitHub.